A radio station's song-request bot uses a remote playlist server with many tools, one of which wipes the whole queue. The developer's workaround is a system prompt line begging Claude never to touch it.

The MCP connector (beta), which joins the Messages API to remote Model Context Protocol (MCP) servers, offers configuration for this. A request can enable all of a server's tools, allowlist specific tools, denylist unwanted ones, or give individual tools custom settings. These choices live in the `mcp_toolset` entry of the `tools` array.

A denylist fits the station. The `enabled` field defaults to `true`, so only the unwanted tool needs an override in `configs`:

```json
{
  "type": "mcp_toolset",
  "mcp_server_name": "playlist",
  "configs": {
    "clear_queue": { "enabled": false }
  }
}
```

An allowlist is the reverse: `default_config` sets `enabled` to `false`, and `configs` turns chosen tools on.